`multiagent` is the agent configuration field in Claude Managed Agents where dynamic workflows are enabled. Dynamic workflows let the agent run many agents in phases as a background workflow run. The configuration is:

```
multiagent: {type: "multiagent_20261001", workflows: {type: "enabled"}}
```

It can be combined with a roster of agents, so enabling workflows does not require giving a roster up.